**Separate counters for throttled and overloaded calls (Python)**

*Need two metrics from my Python Claude API client: one for rate limits, one for overload. Shortest way?*

Catch `anthropic.APIStatusError`, which covers non-2xx HTTP responses, and compare `e.type`, the API's error type string:

```python
try:
    msg = client.messages.create(...)
except anthropic.APIStatusError as e:
    if e.type == "rate_limit_error":
        ...  # handle rate limiting
    elif e.type == "overloaded_error":
        ...  # handle overload
    else:
        raise
```

The first branch corresponds to a 429, and the second to a 529, when the API is temporarily overloaded. Should you add retries later, both are retryable, except a 429 caused by a monthly spend cap. Network failures before a response raise `anthropic.APIConnectionError` in Python, so this clause won't count them.